Priya maintains a customer-help chatbot for a furniture retailer. Every call her code makes to the Claude API carries the same long block of instructions, and she has noticed two things: replies take longer than she would like, and the bill includes reprocessing that block over and over.

Prompt caching in the Claude API addresses both complaints. It is an optimization feature that makes requests faster and cheaper when an application keeps sending Claude the same content. Priya marks her instructions as cacheable by sending them as a text block with `"cache_control": {"type": "ephemeral"}`.

One condition decides whether she gains anything: the repeated content must be identical from request to request. Instructions that are reworded or regenerated on each call get no benefit. Many applications resend exactly the same text very often, and hers is one of them, so the feature fits.